Marcus tests software for a logistics firm and is adding an on/off switch and an upper limit to his Claude Code plugin's settings file, `.claude/plugin-name.local.md`. His bash script has to act on both. The parsing reference in the plugin-settings skill of Anthropic's plugin-dev toolkit extracts each with `grep` and `sed` from `$FRONTMATTER`, the YAML block between the file's `---` markers, and then treats them differently.

A boolean arrives as a string, so it is tested by string comparison:

```bash
ENABLED=$(echo "$FRONTMATTER" | grep '^enabled:' | sed 's/enabled: *//')
if [[ "$ENABLED" == "true" ]]; then
  echo "Enabled"
fi
```

A numeric field is validated with a regex first and only then used in a numeric comparison such as `-gt`:

```bash
MAX=$(echo "$FRONTMATTER" | grep '^max_value:' | sed 's/max_value: *//')
if [[ "$MAX" =~ ^[0-9]+$ ]]; then
  if [[ $MAX -gt 100 ]]; then
    echo "Too large"
  fi
fi
```

The regex lets Marcus's comparison run only when the value is all digits.